Fewer people than usual seem to be reacting to a nonprofit's emails, and Daniel, its fundraising coordinator, can't tell whether messages are failing to arrive or simply being ignored. He also owes donors a new appeal by Friday.

His organization sends through Customer.io, so he can use the Customer.io connector for Claude. Through it, Claude can analyze deliveries, opens, clicks, and conversions, the measures that show how far messages got and what recipients did. It can also diagnose deliverability, the question of whether emails reach recipients. For the appeal, Claude can draft the email, QA it (check its quality), and publish it in Customer.io's Design Studio. Daniel might begin with a prompt the connector's listing suggests, "Why did deliveries drop this week?", and then ask for the draft.